**Getting through the prompts before a Claude Code development channel loads**

Up to three questions stand between launch and an open session when testing a custom Claude Code channel in the research preview. An untrusted folder, with no trusted folder above it, triggers a trust prompt first; pick the **Yes** option. Next, a server newly added to a project-level `.mcp.json` produces a one-time message like "New MCP server found in this project: webhook", answered with **Use this MCP server**. Last comes a warning naming the development channels, where **I am using this for local development** continues and **Exit** quits. This sequence follows a launch with `--dangerously-load-development-channels`.